**We switched production to the faster Claude API setup our eval picked. Anything left to do?**

One check remains. After cutover to the configuration chosen by a measured latency-optimization search, the staged comparison of many changes on an eval, look at your production timing logs. Read them at the latency percentile you chose for the search, the same one at which the hand-over reported seconds for the results and the baseline (the setup you ran before). The reported numbers came from a final re-run on eval tasks, and the production logs show the timing on live traffic. Using the same percentile keeps the two figures comparable.